For long-running, complex and asynchronous work, the model Anthropic presented in July 2026 was Claude Fable 5. At that time Anthropic called it its most capable generally available model. Both the ranking and the statement of purpose appear in the article "Working with Claude Fable 5 in Claude Cowork," dated July 16, 2026.